# Troubleshooting `ant apply`

`ant apply`, part of Anthropic's `ant` CLI, prints a plan, creates or updates Claude Managed Agents resources from files, and records their IDs in `claude-lock.json`. It needs `ant` 2.18.0 or later. Four symptoms have specific causes.

**It refuses a deployment that nobody edited.**
Run `ant --version`. Some versions older than 2.18.0 read the `async_tools` field in the deployment's response as an edit. Updating to 2.18.0 or later is the fix.

**It refuses a deployment on 2.18.0 or later.**
Find out whether the deployment was paused or unpaused since its last apply. From 2.18.0 that change causes a refusal, even when no person acted and the server paused the deployment after a failed run. The apply needs `--force`. Each time, first confirm that nobody made other changes to the resources, and only then add the flag.

**The plan shows no change after a nested key was deleted.**
Suppose `permission_policy` was removed from a toolset's `default_config`, or `default_config` was replaced by `{}`. Neither is the way to reset a value. After a deletion, `ant apply` can report nothing to do and leave the old value in place, and any other update to that resource can then reset the key to its default without the plan showing it. State the full value you want, even when it is the default:

```yaml
tools:
  - type: agent_toolset_20260401
    default_config: {permission_policy: {type: auto}}
```

Keys under `metadata` behave differently: deleting one does remove it.

**There are now two copies of an agent.**
If the original came from the Console, `ant beta:agents create` or an SDK, `ant apply` could not adopt it. A file that describes such a resource creates a second one, and later runs update that new one.